Whether an AI tool succeeds or fails in a life sciences organization is ultimately decided, in Anthropic's view, by three groups of practitioners: bench scientists, bioinformaticians and regulatory specialists. Support from executives and department heads is therefore only part of what an AI effort needs. For that reason, Anthropic's Enterprise AI Transformation Guide for Life Sciences places these practitioners in the coalition of stakeholders that leaders should build.